**Comparison: the five issue types in Canopy**

The Canopy build plan, a project specification in Anthropic's archived riv2025-long-horizon-coding-agent-demo repository (built for the AWS re:Invent 2025 demo), defines five issue types for its JIRA-like app: epic, story, task, bug and subtask.

| Type | What it represents | Parent | Children |
|---|---|---|---|
| Epic | Large body of work spanning multiple sprints | None listed | Stories, tasks, bugs |
| Story | User-facing feature or requirement | Epic | Sub-tasks |
| Task | Technical work item | Epic | Sub-tasks |
| Bug | Defect or issue to fix | Epic | Sub-tasks |
| Subtask | Breakdown of a parent issue | Story, task or bug | Not allowed |

Stories and tasks differ in how they are sized. A story follows the pattern "As a user, I want X so that Y" and is estimated in story points. A task, which covers work such as development or infrastructure, may be estimated in story points or in time.

Bugs are set apart by urgency and color. The plan describes them as often urgent or high priority, and gives them a red/terracotta color for visibility.

Epics carry the features of a container. An epic's progress is calculated from its children, it is displayed on the Roadmap timeline, it can have due dates for that timeline, and it is color-coded for visual identification.

Subtasks sit at the bottom of the hierarchy. They use simple checkbox-style completion and contribute to the progress of their parent. The plan rules out sub-tasks of sub-tasks, so nesting stops at that level.